Two versions of the same failure puzzle a developer working on a meeting-agenda bot for Claude Fable 5.2: the terminal showed a long error message, while the saved results file holds a shorter one. No data was corrupted.

`drop_block_probe.py`, which replays captured requests against the Claude API to test preserved thinking (the check binding each `thinking` block to the conversation before it), limits error text in its `--json` output on purpose. A 400 raised by the conversation check is saved as a reconstruction of its fixed form, made of the block path, the fixed clause and the first-changed-message diagnostic; the server's own line is never stored. Any other error shrinks to its type and field path, since API validation messages can echo values from the request. The complete text still prints on the terminal.